# Drug or device: how the Synopsis changes

Anthropic's clinical-trial-protocol skill, published in the anthropics/healthcare repository on GitHub, covers both drug trials and medical device trials. The Synopsis that it has Claude write as protocol Section 1.1 uses one layout for both: a Field | Content table of 12 rows. Those rows are Title, Short Title, Protocol Version and Date, Study Description, Objectives, Endpoints, Study Population, Phase, Description of Sites, Description of Study Intervention(s), Study Duration and Participant Duration. The instructions split by product type in three places.

| Synopsis item | Drug | Device |
|---|---|---|
| Phase within the full title | "Phase 2" or "Phase 3" | May be omitted, or "Pivotal" |
| Phase row | "Phase 2" or "Phase 3" | "N/A" or "Pivotal Study" |
| Description of Study Intervention(s) | Name, dose, route, frequency | Name, classification, brief description of intended use |

In both cases the intervention row also describes the comparator or control.

The remaining parts of the title follow a single rule for both product types. A full title names the study type, for example "A Randomized, Double-Blind, Placebo-Controlled", along with the intervention name, the indication and the population. The Short Title is limited to 50 characters or less, and the version row reads "Version 1.0 Draft" together with the current date.

The Study Description also has one set of instructions. Claude writes 3-5 sentences that cover the purpose of the study, its population, the intervention or interventions, the comparator if there is one, the primary outcome and a statement of the hypothesis.